**Q: If I toggle a connector off in Claude for Outlook, is it fully disabled, and does that undo my "Always allow"?**

Disabled on that device, yes. Undone, no. You switch a connector off by selecting the + button at the message box and then "Connectors". From then on, the add-in stops offering that connector's tools to Claude on the device, and if Claude still attempts a call to the connector, the add-in refuses it.

The "Always allow" choice you made on the connector's approval card, such as "Always allow Microsoft 365 tools", isn't erased. It sits unused while the connector is off and applies again as soon as anyone switches the connector back on.